The `status` body parameter of Update API Key, a beta endpoint of the Claude API, sets the status of an API key. It is optional, accepts null, and otherwise allows three values: `"active"`, `"archived"` and `"inactive"`. It travels in the JSON body of `POST /v1/organizations/api_keys/{api_key_id}`, as in this call:

```bash
curl https://api.anthropic.com/v1/organizations/api_keys/$API_KEY_ID \
    -H 'Content-Type: application/json' \
    -H 'anthropic-version: 2026-10-21' \
    -H "Authorization: Bearer $ANTHROPIC_API_KEY" \
    -d '{"status": "inactive"}'
```